Dr. Lindqvist, an immunologist, got a tidy summary of a privacy policy from Claude and realized she had no way to tell whether it was right. The Claude Academy course AI Fluency for Scientists (beta) teaches a way to make such answers checkable. In the claude.ai chat, she tells Claude to answer from the document only and adds this line:

```
For each question, give me a short answer, and cite the specific language from the privacy policy.
```

The citations give her something to look up. She opens the policy, finds each quote, and reads the whole policy section around it, not only the quoted words. That reading lets her validate Claude's answers herself. If the answers prompt her to change any settings, she can then follow Claude's instructions for doing so.